# Choosing How to Define and Read Structured Output in Ruby

Structured outputs in the Anthropic Ruby SDK make Claude's reply follow a JSON schema set through `output_config`. Using them involves three choices.

**A class or a raw schema?** `output_config` takes either of two forms.

- `{format: MyModel}` passes a class that inherits from `Anthropic::BaseModel`. It fits when the format is described in Ruby.
- `{format: {type: :json_schema, schema: {...}}}` passes a raw JSON schema. It fits when the schema already exists as data.

**The message or the text block?** With `output_config` set, the SDK parses the response and validates it against your model without further code. Two accessors expose the result.

```ruby
message.parsed_output

text_block = message.content.grep(Anthropic::Models::TextBlock).last
text_block.parsed
```

`parsed_output` is the shortcut on `Message`, and it yields the parsed model instance or `nil`. `TextBlock#parsed` reads from the block itself. It also yields the model instance, but after a failed parse it holds `{error: "error message"}`. Choose the block when you want to see why parsing failed.

**One response or a stream?** `anthropic.messages.create` returns the finished message. To show progress, pass the same `output_config` to `anthropic.messages.stream`. In this example `anthropic` is an `Anthropic::Client` and `MyModel` is your `BaseModel` class.

```ruby
stream = anthropic.messages.stream(
  model: "claude-sonnet-5-6",
  max_tokens: 1024,
  messages: [{role: "user", content: "give me some famous numbers"}],
  output_config: {format: MyModel}
)

stream.text.each { |text| print(text) }
stream.accumulated_message.parsed_output
```

What arrives during the stream is raw text. The parsed object becomes available only once the stream has completed.